A solar installer's monitoring service has a timer, written by a developer who has since left, that refreshes the login an alerting agent uses for an equipment MCP server. When the timer drifts, alerts stop.

If the server supports them, workload authorization grants in Claude Managed Agents remove that timer. The feature is in beta and available by request. The team adds a `wag` credential to a vault and registers the returned issuer URL with the server's authorization server. Anthropic then handles the access token on three triggers: it requests one the first time a call needs it, requests a fresh one when the current token nears expiry, and requests another whenever the MCP server answers with a 401. Each request exchanges a grant, a short-lived signed JWT identifying the agent and organization. The team has no token to store or rotate.